While tidying configuration for her startup, Ingrid copies a list of every domain her Claude setup talks to and nearly pastes it into the destinations for a database API token. The list includes Anthropic's own hosts.

She's editing an entry in the secrets file of Claude Code's self-hosted Agent Proxy. That file lets credential values stay on the proxy's side rather than in claude.ai, and each entry's `allowed_hosts` decides where its secret may go. Anthropic's hosts should stay out of that list. With them included, the secret can reach Anthropic, and so can a Google Cloud ID token that the proxy creates.

Ingrid drops the copied list and names only the service the token is for:

```yaml
example-api-token:
  material: file:/etc/agent-proxy/secrets/example-api-token
  allowed_hosts: [api.example.com]
```

After installing the changed file, she restarts the proxy so it reads the new list.